A community-wiki helper on the Claude API needs Claude to see a notes file that any member can rewrite, without treating it as commands. Such text belongs in a `tool_result` block, and there are two ways to get it there.

The first is to tell Claude to read the file with a tool, without including its text. The second is to append the call yourself after the next user message: an `assistant` message with a `tool_use` block for a declared file-reading tool, directly followed by a `user` message with the matching `tool_use_id`. Here `read_file` is the app's own tool:

```json
[
  {"role": "assistant", "content": [
    {"type": "tool_use", "id": "notes_v1", "name": "read_file", "input": {"path": "notes.md"}}]},
  {"role": "user", "content": [
    {"type": "tool_result", "tool_use_id": "notes_v1", "content": "(file text)"}]}
]
```

Both messages stay in place. Each new version of the file gets a new appended pair with a new `id`.